# The Google Cloud project as the center of a `vertex` configuration

When a self-hosted Claude Managed Agents server has `inference.provider` set to `vertex`, it sends model calls to Claude Models on Google Cloud (Google managed). Most requirements of this setup attach to one Google Cloud project, the one named in `inference.project_id`.

```yaml
inference:
  provider: vertex
  region: global
  project_id: my-project
  model_id_overrides:
    claude-haiku-4-5: claude-haiku-4-5@20251001
```

The project is where calls are made and where they are billed. Two things must be enabled in it: the `aiplatform.googleapis.com` API and each Claude model that your agents use. The calling identity holds its role there too, and that role is `roles/aiplatform.user`.

The server finds that identity through Google Application Default Credentials. These resolve to the file named in `GOOGLE_APPLICATION_CREDENTIALS`, or to the service account that Compute Engine, Cloud Run, or GKE attaches.

`region` cannot be omitted. It accepts either `global`, as shown, or a location of Google Cloud's Agent Platform such as `us-east5`, provided the location offers the models you use.

None of these Google Cloud details reach the agent definition. An agent names its model by Claude API ID, for example `claude-opus-5-6`, and the server translates that ID for the provider. The definition therefore works as written wherever the model is served, although a model newer than the server's release might first need adding to the server's settings. The optional `model_id_overrides` map covers an account that holds a model under another ID. The key is the Claude API ID, the value is the account's ID, and both must name the same model.